Harvest season brings an agricultural cooperative a flood of soil test reports. Its agent, on self-hosted Claude Managed Agents, spreads them across more than a hundred helper agents at a time, and the engineer preparing the Kubernetes cluster wants a memory figure that she can defend.

The helpers come from dynamic workflows (in beta): an agent writes a script that starts many agents and combines their results. Each server runs up to 128 workflow agents at once under the default `scheduler.max_concurrent_turns`. For a server whose runs often approach that number, the recommended memory is 8 GiB. Add 1 GiB if the deployment uses the Files API.

She enters the figure in `limits.memory`, under `server.resources` in the server values file. The matching CPU recommendation is 4 vCPUs per server, set with `requests.cpu` in the same place. On Docker Compose, she would size the host.